To report how many distinct users Claude answered across the selected organizations of a Claude for Government tenant, don't sum lines. In the **By organization** and **By billing account** exports from the tenant admin portal's beta **Analytics** page, someone who moved from one organization to another can appear in several lines, so summing any column that starts with `active_users` can repeat people. The repeat-free number is in the **Totals** file, in the column `active_users_counted_once`.